The `root-cause-capa` skill in Claude for Manufacturing tells Claude to refuse to correlate when time alignment between plant systems cannot be verified. Claude is not to fall back to approximate matching, and it is not to soften the refusal with a hedge. The skill's illustrative reply cites a 47-minute skew between the historian and the MES (manufacturing execution system) that has not been re-checked, and explains that an error larger than the window being reasoned inside would make any correlation unsafe.